# How to work with project tags from the Anthropic Rust SDK

Project tags are spread over three beta resources below `client.beta().organization().apps()`: tag keys, the values of a key, and the tags of a project. Awaiting each call returns the type named.

**1. Find the tag key.** Call `project_tag_keys().list(ProjectTagKeyListParams)`, which sends `GET /v1/organizations/apps/project_tag_keys` and returns `Page<BetaProjectTagKey>`. With a key's ID already in hand, `retrieve(ProjectTagKeyRetrieveParams)` fetches one `BetaProjectTagKey` from `GET /v1/organizations/apps/project_tag_keys/{project_tag_key_id}`. These two reads are all that `project_tag_keys()` offers.

**2. Look at the key's values.** `project_tag_keys().values().list(ValueListParams)` sends `GET /v1/organizations/apps/project_tag_keys/{project_tag_key_id}/values` and returns `Page<BetaProjectTagValue>`.

**3. Add a value if it is missing.** `values().create(ValueCreateParams)` sends `POST` to that same path and returns a `BetaProjectTagValue`. Check the value before sending it, because `values()` has neither an update method nor a delete method.

**4. Read and change the project's tags.** Both calls use `/v1/organizations/apps/projects/{claude_project_id}/tags` and return `BetaProjectTags`:

```rust
// retrieve_params: TagRetrieveParams, update_params: TagUpdateParams
let current = client.beta().organization().apps().projects().tags()
    .retrieve(retrieve_params).await; // GET
let changed = client.beta().organization().apps().projects().tags()
    .update(update_params).await; // POST
```

The path parameter changes between the steps. Keys and their values are addressed by `project_tag_key_id`, while a project's tags are addressed by `claude_project_id`.